To act on a finished Zoom cloud recording, a webhook handler needs the meeting's identifier and its list of files. The sample handler in the Zoom plugin for Claude (Recording & Transcription guide) splits the request body into `event` and `payload`, checks for the `recording.completed` event, and then iterates over the files before answering with `res.status(200).send()`.

```javascript
const { event, payload } = req.body;

if (event === 'recording.completed') {
  const { uuid, recording_files } = payload.object;
  for (const file of recording_files) {
    // handle each file
  }
}

res.status(200).send();
```

Both values it needs, `uuid` and `recording_files`, are found in `payload.object`.